An on-premise team running OpenShift or kubeadm already has a signed identity for each of its pods: the cluster issues OIDC JSON Web Tokens through service account token projection, with its own API server as issuer. The same holds for k3s and other on-premise distributions. Presenting those tokens to Anthropic in order to call the Claude API is the Kubernetes setup of Workload Identity Federation, abbreviated WIF.